Gareth, an IT administrator at an engineering consultancy, installed the company's provisioning tool under `C:\Program Files\Acme`. The folder name has a space, and he needs Claude Desktop to treat the whole path as one program when staff create a remote machine for Claude Code.

In the `command` field of an `sshHostCommands` entry, the setting that has Desktop run a tool to create a machine and connect over SSH, a program path containing a space goes in single quotes:

```json
"command": "'C:/Program Files/Acme/acme-dev.exe' create"
```

Two limits apply. Quotes, single or double, require Claude Desktop v4.16336.0 or later, so Gareth checks the version on staff computers. They also work only around the program's path. If he needs a quoted argument, he moves it into a `.cmd` or `.bat` file on Windows, or an executable script with a shebang line on macOS and Linux.